`finalMessage()` returns a turn's accumulated message from a `BetaMessageStream` in Claude's TypeScript SDK, and you call it with `await`. It belongs to the streaming pattern of the tool runner, the beta helper that automates tool calls, created with `stream: true`. Two nested `for await` loops cover turns and events, and the pattern finishes by logging `await runner`.

```typescript
for await (const messageStream of runner) {
  for await (const event of messageStream) {
    console.log("event:", event);
  }
  console.log("message:", await messageStream.finalMessage());
}

console.log(await runner);
```